**Q: Our security team lives in a vulnerability management tool and won't adopt another dashboard. I assume Claude Security can only export one way, so we'd still be closing things by hand in Claude.ai?**

That assumption is mistaken, because the Claude Security API handles resolving as well as pulling. You can bring findings into your ticketing, vulnerability management, and reporting tools, and you can resolve them from there too. Triage and status then live alongside everything else your team already uses. To get started, create a personal access token in Claude Security settings, then use the API from your own systems. A finding is a vulnerability that Claude has reported in a Project's repositories. Claude Security is available in beta to organizations with a Claude Enterprise account.